**The `memory` entry in `tools`**

`{"type": "memory_20250818", "name": "memory"}` is the complete configuration of the Claude API memory tool, the feature through which Claude 4 and later models store files across conversations. The `type` field selects the tool, and the `name` field has one allowed value, `memory`. Nothing else goes in the entry. Because Anthropic provides this tool, you do not define an input schema for it. Your application still has to implement a handler that runs the memory commands Claude requests.